How much of a harness's `CLAUDE.md` is still needed can change when a new model ships. According to the anthropics/cwc-long-running-agents README, newer models drift less and self-scope better, and no layer is more sensitive to model capability than the agent-maintained handoff, where the agent writes progress notes and commits for the next session. The suggested test is to disable harness pieces singly, by commenting them out after each model release, and observe which ones still carry weight. The README names this practice "Re-simplify on model upgrades."